Intuit Accountant Suite is a Claude connector that lets accountants request reports on QuickBooks client books in plain language. The available reports are profit and loss, balance sheet, cash flow, trial balance, general ledger, and A/R and A/P aging (accounts receivable and accounts payable). Users can also have sales broken down by customer or by product, or create custom reports.